**`managed-agents-2026-04-01`**

`managed-agents-2026-04-01` is the beta header for Claude Managed Agents. The product carries beta status on each of the four platforms that offer it:

| Platform | Status |
| --- | --- |
| Claude API | beta |
| Amazon Bedrock | beta |
| Claude Platform on AWS | beta |
| Claude Models on Google Cloud (Anthropic managed) | beta |

None of these platforms lists Claude Managed Agents at any status other than beta.